**Q: I have `GIT_ASKPASS` set so git can get my password. Why does Claude Code still fail to clone my plugin marketplace with `terminal prompts disabled`?**

Claude Code doesn't use that program. When it clones a marketplace from a git repository, it turns off git's prompts and askpass programs (helpers git calls to request a password), including one set in `GIT_ASKPASS`, and it runs SSH in batch mode. If git needs to prompt, the clone's error includes one of these:

```text
fatal: Cannot prompt because user interactivity has been disabled
terminal prompts disabled
fatal: unable to get password from user
```

Only credentials git can get without a prompt or askpass program succeed. For HTTPS, your git credential helper must hold a token for the host. For SSH, `ssh -T git@<host>` must succeed without a passphrase prompt, with the host already in `known_hosts`.